**Dotted versions such as `acme-claude-sonnet-4.6`**

A model ID with a dotted version, such as `acme-claude-sonnet-4.6`, is misread by Claude Desktop on third-party (3P) releases before 4.16336.0. Sessions on those releases treat the ID as Claude Sonnet 4 and send no effort level, the setting for how much thinking Claude puts into a response. Write the version with hyphens, as in `acme-claude-sonnet-4-6`, until every device runs Claude Desktop 4.16336.0 or later.